Readers who want more detail on Ruby LSP have two suggested places to go: the GitHub repository Shopify/ruby-lsp and the Ruby LSP website, hosted at shopify.github.io/ruby-lsp. Both are linked for more information from the README of the ruby-lsp plugin for Claude Code, in Anthropic's claude-plugins-official repository.